# Lab exercise: asking many questions of one long manual

**Goal.** Build a small Python SDK script that sends several questions about the same product manual to the Claude API, and see where prompt caching lowers the bill.

**Background.** Spending on the Claude API can be managed in three ways: cache context that repeats, select a model that fits the task, and count tokens ahead of a request to estimate its price. This lab practices the first. For the model it takes `claude-opus-5-6`, the default choice for most tasks, priced at $4.00 per 1M input tokens and $20.00 per 1M output tokens.

**Procedure.** Load the manual, about 50KB of text, into `manual_text`. Place it in the `system` prompt and turn on automatic caching, the simplest form of prompt caching. It takes one top-level argument, `cache_control={"type": "ephemeral"}`, which caches the last cacheable block of the request.

```python
import anthropic

client = anthropic.Anthropic()

def ask(manual_text: str, question: str) -> str:
    response = client.messages.create(
        model="claude-opus-5-6",
        max_tokens=16000,
        cache_control={"type": "ephemeral"},
        system=manual_text,
        messages=[{"role": "user", "content": question}],
    )
    return next(block.text for block in response.content if block.type == "text")
```

**Check your understanding.**

- *Does the first call get a discount?* No. It pays full cost, and the saving arrives on subsequent requests.
- *Which tokens become cheaper?* Only the cached portion of a later request is billed at the much lower price.
- *What percentage is saved?* No single figure applies, because the price of a cache read differs from one model to another.